Some `Stop` hooks in Claude Code really do need more than eight rounds before their condition is met. That runs into a built-in limit: after eight consecutive blocks without a tool call from Claude, Claude Code overrides the hook and ends the turn with a warning. When the extra iterations are legitimate, and the script is not merely failing to notice that it already triggered a continuation, raise the limit with `CLAUDE_CODE_STOP_HOOK_BLOCK_CAP`.